**Trading latency against reasoning depth in Managed Agents**

An agent in Claude Managed Agents (beta) that should prioritize quick responses over deep reasoning uses `low`, and one that needs a balance of the two uses `medium`. Deeper reasoning is favored by `high`, while `max` puts reasoning depth ahead of latency. An extra-high level, `xhigh`, also exists, with the caveat that some models do not accept it. These five values belong to the `effort` field of the `model` config object in a Create Agent request, `POST /v1/agents`.

```json
{"model": {"id": "claude-sonnet-5-6", "effort": "low"}}
```